**Q:** I'm new to Managed Agents and looking at two folders in the claude-quickstarts self-hosted sandbox examples, `docker/` and `docker-memory/`. What actually runs inside the containers in each?

**A:** In `docker/`, each container runs the CLI command `ant beta:worker run` and authenticates with the environment key, the same credential the host uses to poll for work.

The `docker-memory/` container runs something different: `worker.py`, which uses the Python SDK's `EnvironmentWorker`. It holds only a per-session token, so the environment key never enters the container. The session's memory store is mounted at `/mnt/memory/<slug>`, and edits are synced back to the store. Both demos start one short-lived container for each session the host claims.